**A conversation between two engineers about grading in Claude Managed Agents**

*Noor has just launched her first outcome in Managed Agents (beta): a task with a rubric, which a separate grader scores after each iteration of the agent's work.*

**Noor:** The stream keeps sending `span.outcome_evaluation_ongoing`. Where is the grader's thinking? I hoped to see how it reads my rubric.

**Felix:** It isn't exposed. That event is a heartbeat with the `outcome_id`. It tells you the grader is running, and the reasoning stays opaque.

**Noor:** My rubric says "the summary reads well". Is that enough?

**Felix:** It's too vague. The grader takes each criterion independently, and loose wording makes the revise loop noisy. Compare "data looks good" with "CSV has a numeric `price` column". The second can be graded explicitly.

**Noor:** The requester gave me a task description and nothing else.

**Felix:** Draft from that. Aim for 5 to 10 concrete criteria, and make sure they cover format, required content and a quality floor. Add a comment marking it as a starter rubric, then tune it. For a session with one deliverable, keep the outcome even though nobody handed you a rubric.

**Noor:** I'm unsure what the quality floor should be.

**Felix:** Does an approved summary exist from an earlier project?

**Noor:** Yes, one from March.

**Felix:** That's a known-good artifact. Have Claude analyze it, and turn the analysis into your rubric. Rewrite any vague observation as a checkable statement before it goes into the `rubric` field of `user.define_outcome`.